**Q: Hi! I'm pretty new to CI work and reading through Anthropic's On-Call Kit examples. The INC-2005 story ends with some kind of takeaway. What is it, and what does it mean?**

The fictional test-fixture incident INC-2005 in anthropics/oncall-kit closes with this recorded lesson: "a green pipeline with a shrinking executed-test set is a coverage incident, not a quiet day."

A green pipeline is one that reports no failures, and the executed-test set is the group of tests that actually ran. In the invented story, a skip-filter change over-matched and the executed count dropped 9%, yet the pipelines stayed green the whole time because nothing failed. Priya Shah writes the lesson when resolving the incident, after the revert is merged and the count has recovered.